**Q: We're using adaptive randomization. I recall that the NIH-FDA clinical trial protocol template wants the randomization text linked to the statistics part in that case. Am I remembering right?**

You are. When adaptive randomization or other methods of covariate balancing/minimization are employed, Section 6.3 (Measures to Minimize Bias: Randomization and Blinding) should include a cross link to the methods of analysis in Section 9, Statistical Considerations. For design techniques to avoid bias, the template directs writers to the International Conference on Harmonisation (ICH) Guidance for Industry E9 Statistical Principles for Clinical Trials. A copy of the template is bundled with the clinical-trial-protocol skill in Anthropic's anthropics/healthcare GitHub repository.